Reading a single thinking block and toggling the whole set are separate actions in Claude Code's VS Code extension. For the whole set, Ctrl+O opens or closes every block; for one, a click opens just the block that was clicked. Claude Code 2.1.336 made this change in the interface that Anthropic's changelog calls the new look.